Steve Corfield, head of global business development and partnerships, was quoted in Anthropic's July 23, 2026 announcement about the Claude Certification Program. He said: "The companies that pull ahead over the next twelve months will be the ones with enough skilled people to put Claude to work on their hardest problems." He added that every major technology shift has been carried by a trained, trusted workforce, and that AI is no different.